**Two overlapping continue requests from one response**

Only one continue request at a time can run from a given response `id` on a message thread, the Claude Messages API beta that keeps a conversation on the server. A second one sent while the first is still running gets a 400, and the request in the way is usually the caller's own previous try. The caller can let it end and carry on from the `id` it returns, or start over with the whole conversation in a new create request. This overlap is reported as `thread_continue_in_flight`.